**Custom BAA for HIPAA-ready Claude API access**

A negotiated or custom Business Associate Agreement (BAA) is the route to HIPAA-ready Claude API access for organizations that can't use Anthropic's standard BAA. It is arranged through the Anthropic sales team at claude.com/contact-sales. On this path, Anthropic executes the BAA and then enables HIPAA readiness for the organization. The other path, in which eligible organizations accept the standard BAA directly in the Claude Console, is self-serve.